**Glossary: the vocabulary of server tools on the Claude API**

**Server tool.** A tool that Anthropic runs inside the Claude API, such as web search. Your application sees the call and its outcome in the response, but it executes nothing and returns no `tool_result` for it.

**Client tool.** A tool that your own code runs. It produces a `tool_use` block. User-defined tools are client tools, and so are Anthropic-schema tools such as the Bash tool.

**`server_tool_use` block.** The record of a server tool call. It carries `id`, `name` and `input` fields:

```json
{
  "type": "server_tool_use",
  "id": "srvtoolu_01A2B3C4D5E6F7G8H9",
  "name": "web_search",
  "input": { "query": "latest quantum computing breakthroughs" }
}
```

**`srvtoolu_` prefix.** The start of a server tool call's `id`, which sets it apart from client tool calls.

**Result block.** The output of a server tool, such as `web_search_tool_result` for web search. Its `tool_use_id` points back to the call, and it follows the call in the same assistant turn. One exception affects what a single response shows: if Claude calls a client tool at the same time, the `server_tool_use` block arrives without its result.

**`mcp_tool_use` block.** A call made through the MCP connector. In a turn that also calls a client tool, it behaves like a `server_tool_use` block. It can appear with no matching result block, and the absent result marks the call as unfinished.

**Shared mechanics.** Five topics apply across server-executed tools: the `server_tool_use` block, `pause_turn` continuation (resuming a long turn that the API paused), turns that mix server and client tools, Zero Data Retention (ZDR) eligibility, and domain filtering.